Mei, a data analyst, dispatched a shell command that imports a month of sales records as a background row in Claude Code. The row has gone quiet, and she expects the restart that works for her conversation sessions.

Claude Code won't restart it. For an unresponsive background session holding a conversation, a restart resumes the saved conversation, but restarting a row that runs a shell command would execute that command a second time. For Mei, that could mean importing the same records twice.

She ends the row herself, either by pressing `Ctrl+X` on it in agent view (the list of background rows) or from the shell:

```bash
claude stop <id>
```

After checking what the import managed to finish, she dispatches the command again if she wants another run.